A Claude Tag connector, which gives Claude its own credential for a tool so it can act there from Slack, is picked up by new threads on its own once an admin adds it. A connector that uses a key or token reaches further: it also works in a thread that started before the connector was added. Plugins and skills behave differently, because adding or removing them affects new threads only and a running thread keeps the set it began with.